Midway through a session, a game developer realizes his agent needs to write to a folder outside `/workspace` and `/tmp`. Earlier he allowed a new host on the live sandbox with one command, and he is looking for the matching command for folders.

There is none. In NVIDIA OpenShell, as used by the Claude Managed Agents self-hosted sandbox quickstart (anthropics/claude-quickstarts), no command changes `filesystem_policy`, `landlock` or `process` on a sandbox that has started. The command he used before, `openshell policy update`, handles network rules only.

The way forward is to edit `policy.yaml`, adding the path to `read_write` (or to `read_only` if the agent only reads it), and then create a new session. The script `on-work.sh` reads the file when it creates a sandbox, so the new session's sandbox gets the change. He keeps `/dev/ptmx` and `/dev/pts` writable while editing, or every bash call fails.